**My script checks for a 201 after creating a federation rule on the Claude API. Is that right, and what does the response contain?**

Check for 200 instead. A successful `POST /v1/organizations/federation_rules` returns HTTP 200 with an object whose `type` is `"federation_rule"`. It identifies the rule with `id`, `name` and `description`, and the issuer with `issuer_id` and `issuer_name`. The rule's behavior is in `match`, `target`, `oauth_scope` and `token_lifetime_seconds`. Workspace enablement appears in `applies_to_all_workspaces`, `workspace_ids` and the legacy `workspace_id`; prefer `workspace_ids`, which is ignored at exchange time when `applies_to_all_workspaces` is true. `attributes` is not yet supported and is always null. The object also has `created_at`, `updated_at` and `archived_at`, paired with `created_by_actor_id`, `updated_by_actor_id` and `archived_by_actor_id`.